The gotchas file of the ad-manager skill, part of Anthropic's Small Business plugin, gives this block as its "good" way to ask an owner to approve a budget change. The dollar figures are sample data.

```
Change:      Reduce "Retargeting — All Visitors" daily budget
Costs today: USD 1,200 a month (USD 40/day)
After:       USD 840 a month (USD 28/day)
Net:         Saves USD 360 a month. Expect roughly 4 fewer leads a month.
Reversible:  Yes, immediately
Proceed?
```

Five labeled fields come first, and a direct question closes the block.